**Quick Reference: The CAISey Listing in the Claude Marketplace**

*Where is it listed?* CAISey appears in Anthropic's Claude marketplace at claude.com/marketplace/plugins/caisey. From that page it can be added to Claude through the link labeled "Add to Claude."

*What kind of product is it?* By its listing's own account, CAISey is a research and information tool that is AI-assisted. The listing also says that it is embedded directly into the CAIS platform, the platform on which the alternative investment products that it covers are available.

*What does it give access to?* People who use the CAIS platform get access through CAISey to alternative investment products data. The scope is the data made available on the CAIS platform.

*Which tools does it name?* Under the heading "Tools," the listing gives four identifiers:

- `ask_caisey`
- `get_caisey_session`
- `list_caisey_sessions`
- `render_citation_page`

*How are the identifiers written?* All four are lowercase words joined by underscores, and each opens with a verb: ask, get, list or render. Three include the product's name, while `render_citation_page` does not. Two mention sessions, with the singular in `get_caisey_session` and the plural in `list_caisey_sessions`.

*Does the listing explain each tool?* It gives the four names only. Its descriptive text concerns CAISey as a whole, meaning an AI-assisted tool for research and information that is built into the CAIS platform.